`/tui default` turns off Claude Code's fullscreen rendering, a research preview, and switches back to the classic renderer. Before the switch, Claude Code may show an optional feedback prompt asking what prompted it: type a reason and press `Enter` to send, or press `Esc` to skip. The CLI relaunches into the classic renderer in both cases. Where fullscreen was enabled through the `CLAUDE_CODE_NO_FLICKER` environment variable, unsetting that variable turns it off.